Aleks Mistratov, Head of AI Product at the video editing company Descript, described what his team found about Claude models and taste. "We've found that Claude models do a better job converting very vague and high-level descriptions of taste into concrete edits that are holistically aligned with the user's intent," he said. He added: "This produces more polished final videos with less required direction from the user." The comment appears in a case study covering Descript's use of Claude Sonnet 4.5 and Claude Opus 4.6 in its Underlord agent.